Noor runs a small bakery and has used Claude for a while to plan menus and supplier orders. She understood that Claude kept one written summary of what it remembered and rewrote it once a day. A friend told her this no longer holds, and she wants to know what form Claude's memory takes now.

Anthropic changed how the memory feature in Claude is organized. Memory, meaning what Claude retains from one conversation to the next, is now a set of separate entries, and each entry is filed under a category. These entries replace the single summary that was written once a day. In Claude's Settings dialog, with Memory selected, entries appear under categories such as Habits and People, so Noor will find individual items sorted into groups where she expected one block of text.